**How Claude in Slack spend is sorted**

Claude Tag, the Claude product in Slack, sorts its spend by how the work started. Direct messages count as `dm`, a person addressing Claude in a channel or thread as `engaged`, an unprompted reply as `proactive`, a scheduled routine as `scheduled`, and watching a channel on request as `monitoring`. The list may grow, so integrations should tolerate new values. In the legacy per-user cost report for Claude Enterprise (`/v1/organizations/analytics/user_cost_report`), sending `group_by[]=claude_tag_category` fills in the `claude_tag_category` field, which remains null for usage outside Claude Tag.